# Decision path: `validate_repository` succeeded but nothing was validated

Use this path when the Plugins API (Claude Enterprise) returns a successful response from `POST /v1/organizations/plugin_marketplaces/validate_repository` and the report has `valid: false` with `manifest_error` and `manifest_error_code` filled in. Those two fields mean validation never got to the plugins. Content problems, an unreadable repository included, arrive in the report and not as HTTP errors.

```python
report = client.organization.plugin_marketplaces.validate_repository(
    repository_url="https://github.com/example-org/claude-plugins",
    ref="release-candidate",
)
print(report.manifest_error_code, report.total_plugin_count)
```

1. **Is the code `marketplace_validate_deadline_exceeded`?** The run did not finish inside 120 seconds. Seeing this code at all depends on a client timeout comfortably longer than 120 seconds.

2. **Is the repository private?** The endpoint reads GitHub without signing in, so a private repository is reported as not found, and `marketplace_repo_sign_in_required` is another possible code. Upload a `.zip` to `validate_archive` instead.

3. **Was the intended content read?** `repository_url` is required and must be the `https://` URL of a public github.com repository. `ref` accepts a branch name or a full 40-character commit SHA; omitted or `null`, it selects the branch a synchronization would read, typically the default branch. A branch that does not exist is described in `manifest_error`.

4. **Is `marketplace.json` sound?** A missing, malformed or over-limit file sets the same two fields. `total_plugin_count` normally counts the plugins that file declares and is `0` when it could not be read.

After the manifest is readable, check external plugin sources. Both validators read those on GitHub anonymously, so private ones appear as not found. Sources hosted elsewhere are never fetched; they normally draw `marketplace_validate_source_not_checked` and are examined when the marketplace synchronizes.